**Requirements for custom Claude for Android widgets**

Custom home screen widgets, which Claude makes in a chat for Android phones and tablets, have three software requirements: the latest version of the Claude app, Android 12 or later, and Android System WebView 140 or later. The feature is in beta on the Pro, Max, and Ultra plans. Model choice affects quality, since Claude makes the best widgets with the newest Opus or Sonnet model.